`max_retries()` configures or disables retries in the Anthropic Rust SDK, which is in beta. On the client builder it sets the default for all requests, and chained onto a call before `.await` it applies to that single request. Without it, the SDK retries certain errors up to two times.

```rust
// Configure the default for all requests:
let client = ClientBuilder::from_env().max_retries(0).build()?;
// Or, configure per-request:
let message = client.messages().create(params).max_retries(5).await?;
```